**Four numbers that govern an Agent Skill: questions and answers**

An Agent Skill is a directory of instructions and resources for Claude, built around a file called `SKILL.md`. That file opens with YAML frontmatter and continues with a body of instructions. Four figures come up repeatedly during authoring: 64, 1,024, 500 and three.

*Which frontmatter fields are mandatory?*
There are two, `name` and `description`, and each is subject to its own validation rules.

*What does 64 refer to?*
It is the longest a `name` can be, counted in characters. Length is only one of the rules for this field. The value may use nothing but lowercase letters, numbers and hyphens, and it cannot include XML tags or reserved words.

*And 1,024?*
That is the character ceiling for `description`. The field also cannot be left empty, and XML tags are not permitted in it.

*Is 500 a character count too?*
No, it counts lines, and it applies to the body of `SKILL.md` rather than to the frontmatter. Staying under 500 lines is the guidance for optimal performance. An author with more material than that splits it into separate files using progressive disclosure, an arrangement in which Claude reads additional files only when a task needs them.

*Where does three come in?*
Three is the minimum number of evaluations to create before the Skill is shared. Evaluations are one of four testing items. The others are testing with Haiku, Sonnet and Opus, testing with real usage scenarios, and incorporating team feedback where that applies.

*Does valid frontmatter mean that a Skill is ready to share?*
It means that the field rules are satisfied. The length of the body and the testing items are separate checks that the author still has to make.